"A launch that checks all 8 boxes but misses a sector regime still ships with a hole," says the launch-review skill of the product-legal plugin in Anthropic's claude-for-legal repository. Because its base framework is enterprise-SaaS-shaped, Claude is to raise the sector regime before severity is calibrated and to pair an extra question with the base question in every affected category. This applies to launches in health, education, financial/fintech, children/minors, employment/HR tech, government/public sector, consumer/retail/marketing, and gaming/loot boxes/in-game currency. The skill calls these additions overlays, listed under its sector hints.